**Q: I tend to write long, dense paragraphs. I've heard Anthropic's cookbooks want them kept to around three to five sentences. Is that true?**

That's correct. The writing-quality guidelines in the cookbook-audit skill, which lives in the anthropics/claude-cookbooks repository and is used to audit cookbook notebooks, call for short paragraphs of 3-5 sentences. That rule is one of five. The skill also asks for clear, concise explanations, and it prefers active voice. Jargon should not appear without a definition, so a technical term needs explaining when you bring it in. Headers should be used to break up sections. If your draft runs to long blocks of text, splitting them into 3-5 sentence paragraphs under headers addresses two of the five guidelines.